The with-and-without test is a per-skill test from step 3 of Anthropic's single-agent-loop-kit, and the kit's upkeep step (Step 5) says to keep it for each skill. It should be rerun at every model upgrade. Skills that the model no longer needs are then retired. The instruction is one of three under "Keep the skill library healthy", next to the use of `/skill-doctor` and `/skill-creator`.